A copywriter at a growing startup is drafting a landing page, but leadership never decided whether the company speaks mainly to small shops or to large chains. The page cannot avoid the subject.

Tribe AI's Brand Voice plugin for Claude Cowork calls such matters open questions: unresolved brand positioning decisions flagged during guideline generation and stored in the guidelines under an "Open Questions" section. The brand-voice-enforcement skill has Claude check for them when generating content. If the content touches one, Claude is to note it and apply the agent's recommendation recorded in that open question, unless the user specifies otherwise. If the question significantly impacts the content, Claude is to suggest resolving it.

Provided the audience decision is listed there, the copywriter can accept the recorded recommendation or state a different choice for this page, and can take the suggestion to resolve it to leadership.